The Zoom plugin's SDK logs reference, in Anthropic's knowledge-work-plugins repository, debugs Web SDK join failures with verbose logging, logged inputs and callbacks on `client.join`:

```javascript
ZoomMtg.setLogLevel('verbose');
console.log('Signature:', signature);
console.log('Meeting:', meetingNumber);
client.join({
  // ...params
  success: (res) => console.log('Join success:', res),
  error: (err) => console.error('Join error:', err)
});
```

For audio and video trouble, it filters `navigator.mediaDevices.enumerateDevices()` by `audioinput` and `videoinput`, then reads the `state` that `navigator.permissions.query` gives for `microphone` and `camera`.